**Estimating costs for an upgrade from Claude Haiku 4.5 to Claude Opus 4.6. Our support conversations run many turns with thinking on. Does old thinking count toward input?**

On Claude Opus 4.6, yes. Claude 4.6 and later models keep the thinking blocks from earlier turns in the context and bill them as input. Claude Haiku 4.5 handles them differently: it strips earlier thinking blocks.

Input counts from Claude Haiku 4.5 therefore leave out something that the newer model will carry and charge for, so include earlier thinking in your estimate for multi-turn Claude API conversations. The same applies to Claude Sonnet 4.6 and to Claude 4.7 or later models such as Claude Opus 5.6. Running a sample of real requests before you move traffic will show the effect on your own conversations.